Before using "Continue in cloud" in a Claude Desktop Code session, a user whose repository has Git LFS objects needs to push them from a terminal. The push that the app makes for that action changed in v2.42304.0 on 2026-10-15, as did the in-folder branch switch and the commit and stash around a branch switch. None of these app-run operations triggers the repository's Git hooks any longer.